# Code review: a script that enables a federation rule

A teammate submitted this bash script for the Claude API's beta Add Federation Rule Workspace endpoint, which enables a workload identity federation rule for a workspace:

```bash
# ANTHROPIC_API_KEY holds our Admin API key
if [ ! -f .rule_enabled ]; then
  curl https://api.anthropic.com/v1/organizations/federation_rules/$FEDERATION_RULE_ID/workspaces \
      -H 'Content-Type: application/json' \
      -H 'anthropic-version: 2026-10-21' \
      -H "Authorization: Bearer $ANTHROPIC_API_KEY" \
      -d '{"workspace_id": "wrkspc_01AbCdEfGhJkLmNpQrStUvWx"}'
  touch .rule_enabled
fi
```

**Blocking: the credential.** The URL, headers and body of the curl command are correct, but the comment says the variable contains an Admin API key, which this endpoint does not accept. Put an OAuth access token with the `org:admin` scope in the Bearer value.

**Remove the marker file.** The `.rule_enabled` guard tries to prevent a repeat call, and the endpoint makes that unnecessary. It is idempotent, so enabling a rule that is already enabled for the workspace returns the existing enablement. The guard also does harm, since `touch` runs even after a failed request and blocks the next attempt.

**Handle errors.** The script ignores the response. This call can fail with any of the general HTTP errors, and also with status 403 and the code `sandbox_egress_restricted`. That code is found at `error.details.error_code` in the response body, so log that field.

**No change needed: headers.** Sending `anthropic-version` is fine. It is an optional string header. The other optional header, `anthropic-beta`, takes an array of AnthropicBeta values, and omitting it here is allowed.